Not every ticket needs escalating. If similar tickets were previously resolved by support, or the customer needs training or guidance and not a fix, the issue stays with the support team. It also stays there when a documented solution or known workaround exists, when it is a configuration or setup matter support can resolve, or when it is a known limitation with a documented alternative. Anthropic lists these conditions under "Handle in Support When" in the customer-support plugin's customer-escalation skill.